**Permissions granted in the wrong place**

"Anthropic's role has access, I set it up in IAM myself," insists the infrastructure lead for a farm-equipment support bot. Yet the Claude Console still shows **Connection failed** each time she tests the company's AWS KMS key.

The location of the grant is the problem. With customer-managed encryption keys (CMEK), where Anthropic uses a key held in the customer's key management service, verification on AWS KMS fails if access is granted through IAM instead of the key policy, the policy attached to the key. Anthropic's role needs access in the key policy itself.

She can see what that policy currently contains:

```bash
aws kms get-key-policy \
  --region <REGION> \
  --key-id <KEY_ARN> \
  --policy-name default
```

If Anthropic's role has no access there, she adds it to the key policy and runs **Verify** again.